**Claude Tag: "Claude can't verify whether it includes guests"**

Claude Tag, the Claude app you mention as `@Claude` in Slack, may reply: "This channel is shared across multiple workspaces, and Claude can't verify whether it includes guests, so Claude can't respond here." The message belongs to channels that span more than one workspace in a Slack Enterprise Grid. It applies where guest access is restricted, meaning the organization limits Claude in channels with Slack guest accounts, and it may be the first notice you see.